A yacht builder keeps a spreadsheet of which tools Claude has in each Slack channel. Last week the hull design channel was opened to a sailmaker's separate workspace, and the developer left the row untouched because nobody had added or removed any tools.

The row needs a second look. In Claude Tag, tools arrive through Bundles, named sets of access attached to a Slack channel or to a workspace, and a workspace attachment normally reaches that workspace's public and private channels. Shared channels differ: sharing a channel with another workspace changes which Bundles apply there. The developer should treat the sharing itself as a change and recheck which Bundles apply in the hull design channel under Claude Tag's rules for attaching to a channel. Any script that manages these attachments uses the Claude Tag API, a beta available to Claude Enterprise organizations only.